Sitelas, a website-building plugin listed in the Claude marketplace, keeps working on a site after it has been published. Its listing names three kinds of follow-up help. The plugin helps the user edit the site, it helps the user answer the messages that arrive through the site's contact form, and it helps the user connect a domain of their own to the site.